**Why the key address column is half empty**

Hannah, a site reliability engineer, exported a spreadsheet of the identity providers her company registered with Anthropic. The column for the signing-key address is blank on many rows, and she suspects a broken export.

The blanks are expected. Her rows come from `platform_federation_issuer_created` activities in the Claude API's compliance activities feed (`GET /v1/compliance/activities`), each recording the creation of an OIDC federation issuer, an external identity provider that federation rules can trust. Two optional fields depend on `jwks_source`, which says how token-signing keys are obtained:

- `jwks_url` is the fixed URL where the issuer publishes its token-signing keys. It is present only when `jwks_source` is "explicit_url".
- `discovery_base` is the base URL for the OIDC discovery document, if a custom base was registered. It is present only when `jwks_source` is "discovery".

An "inline" issuer therefore shows neither field, and a "discovery" issuer without a custom base has no `discovery_base` value.